**A file-reading tool that returns encoded contents**

Say an agent has a tool that hands back a file's contents as a base64 string, and routine tasks start ending in `stop_reason: "refusal"`. That tool is a reasonable suspect. With Claude Fable 5.1, base64-encoded data arriving in context from a tool can set off the safety classifiers even when the work is harmless. Removing the tool from the agent is the fix Anthropic recommends for this kind of false positive.